Cache-invalidating changes are edits that make the Claude API write the affected part of a cached prompt prefix again instead of reading it. They include a change to `effort`, to the thinking configuration, to the `speed` setting, to the system prompt, or to a tool definition. For requests that use structured outputs, changing the output format also invalidates the prompt cache for that conversation.